The monitor step of the Agent Skills lifecycle covers what an enterprise does once a Skill for Claude is deployed. It has three activities: tracking usage patterns, collecting feedback from users, and rerunning evaluations periodically. The repeated evaluations are meant to detect drift or regressions, which can appear as workflows and models evolve after the Skill's original approval.